Fatima is building a small internal status page for her university's software group. Each time someone pushes a new default configuration for Claude Code, she wants the page to show what was saved and when, and so far she has been typing the date in by hand.

The response from `POST /v1/organizations/claude_code/managed_settings/rbac_group_default` already carries that information. This Claude API endpoint returns a `BetaClaudeCodeRBACGroupDefaultManagedSettings` object, and its example 200 response looks like this:

```json
{
  "settings": {
    "foo": "bar"
  },
  "type": "claude_code_rbac_group_default_managed_settings",
  "updated_at": "2019-12-27T18:11:19.117Z"
}
```

Fatima can display `settings` and `updated_at` directly, and use `type` to recognize the object. To get this response, the request needs an organization-level Admin API key with the `write:claude_code_managed_settings` scope and the header `anthropic-beta: ce-claude-code-managed-settings-2026-10-06`. The Claude Code Managed Settings API is in beta and limited to Claude Enterprise organizations.